A property manager in Lisbon looks after several apartment buildings and keeps them in UpHome Admin. She would like to put questions about those buildings to Claude in plain language, but she does not want an assistant that could alter anything in her records.

UpHome Control fits that need. It is a plugin listed in the Claude plugin marketplace, and it lets users ask Claude about the buildings, apartments and controllers they manage in UpHome Admin. The plugin is read-only, so it is meant for looking things up and does not make changes. It is offered for UpHome customers in the European Union, which covers her case.

To get it, she opens the listing at claude.com/marketplace/plugins/uphome-control and selects "Add to Claude".